**Q: Can Claude Cowork kick off the performance review drafts on its own each quarter so they're waiting for me?**

Yes, set it up as a scheduled task. Type `/schedule` in Claude Cowork or open **Scheduled** in the Cowork sidebar, then describe when to run and what to do:

```
/schedule Every Monday at 9am, if a new quarter folder exists under Reviews, run /performance-review for everyone in team-roster.md and write each draft to Reviews/<quarter>/<name>.md.
```

The task runs each Monday at 9am. When a new quarter folder has appeared, it runs your `/performance-review` skill (from the Human Resources plugin, customized by you) for each person on the roster and writes evidence-linked drafts to that cycle's folder, so they are ready before review season opens.